Before a large Claude Enterprise organization adopts your AI security server, load-test it and keep its verdicts quick, because its response time is added to each governed request. Further waits depend on settings. Checked uploads pause for a verdict when file checks are enabled, and responses that yield a tool call frame pause when **Validate tool calls** is enabled; shadow mode removes neither pause. This added latency comes with Inference hooks, where Anthropic calls your server for an allow or deny decision.